# Worked example: building cloud edits on a Mac with Claude Code

Marco is on the Max plan with Claude Desktop v5.11492.5, open on his Mac and already set to let cloud sessions use the computer. He wants a Claude Code cloud session to change his iOS app and check the result with Xcode.

1. He starts a new cloud session himself, outside any project, and sends: "Run the Xcode build on my Mac".
2. Claude asks whether he trusts the session's repositories. He reads the list and confirms.
3. Claude asks to use a folder on his computer. Marco considers the reach before answering. Commands will start in that folder, but files outside it are reachable as well. Auto mode would let Claude run commands and edit files without asking first, and since this is macOS, Claude can run commands without asking in plan mode too, as it can on Linux. He selects **Allow**.
4. Claude fixes a layout bug in the cloud copy of the repository, yet the next Mac build still shows the bug. The cause is that the folder's files are separate from the session's cloud copy.
5. His folder is a clone of a GitHub repository that the session can push to, so he writes: "Push your cloud changes, pull them into the folder on my Mac, and build again." This time the build includes the fix.
6. When he is done, he selects the computer's label at the top of the session and then **Disconnect**. That control is available both on claude.ai and in Desktop.

The session remains unshareable after the disconnect and still opens only on trusted devices.